**Q: Got an empty `data` array and `data_refreshed_at: null` from `user_cost_report`. Does that prove nobody spent anything?**

No, it means there is no export for that period yet. In the legacy Claude Enterprise endpoint `GET /v1/organizations/analytics/user_cost_report`, responses are served from a data export, and `data_refreshed_at` is the RFC 3339 timestamp of the export behind your response. The field is null when no export yet covers any part of the range you requested, and `data` is empty in that situation. Have your code check `data_refreshed_at` before it interprets an empty array, so that a missing export is not recorded as zero spend.